**How to turn on the Compliance API for Claude Models on Google Cloud (Anthropic managed)**

Claude Models on Google Cloud (Anthropic managed) gives a Google Cloud project access to the Claude API run by Anthropic. Account setup creates a dedicated Anthropic organization, and the Compliance API setting described here belongs to that organization.

Timing matters more than the steps do. The Compliance API records no activity events during any period when it is off, and there is no way to recover the missed events afterward. A team that switches it on in March has no activity events for a February in which it was off. If you expect to want an activity history, decide on the setting early.

To change the setting:

1. Open the Claude Console.
2. Go to the Compliance page at `platform.claude.com/data-controls/compliance`.
3. Switch the **Compliance API** toggle.

The Activity Feed is available through the API on this offering. Two details apply when you call it. Address it with the base URL without the workspace, the form that the Safety Cases API and the workspace, usage, cost, and rate limit endpoints also use. Authenticate with Google Cloud credentials, because this offering supports no API keys of any kind, Admin API keys included.

The Compliance API setting and the Activity Feed sit alongside four other compliance and data handling options on this offering: the Safety Cases API (beta), customer-managed encryption keys (CMEK) backed by Google Cloud KMS keys, zero data retention (ZDR), which is arranged on request, and HIPAA readiness.